**Which JSONPath syntax does `groups_jsonpath` take?**

The Claude apps gateway's `oidc.groups_jsonpath` field, which reads groups from a list of objects in the identity provider's token, accepts these parts of RFC 9535 JSONPath:

* `.name` or `['name']` selects a field.
* `[*]` selects each entry in a list.
* `[?@.field=='value']` keeps the entries whose `field` is that string.

You chain them to reach the role names. The expression below uses all three: fields, a filter on `resource_id`, and a wildcard over `permissions`.

```yaml
oidc:
  groups_jsonpath: $.user_authorization[?@.resource_id=='<id>'].permissions[*].name
```

Replace the field names and `<id>` with your provider's. The key goes in `gateway.yaml` in place of `groups_claim` and needs v2.1.331 or later on each gateway replica, because older gateways fail to boot with it.